A project written for LuaJIT, or for any Lua version from 5.1 up to 5.5, falls within the stated support of one Claude Code plugin in the Claude marketplace. That plugin is Lua LSP, an integration of the Lua Language Server that gives Claude Code intelligent code assistance for Lua development.